Marcus, a paralegal, submitted a contract-summary plugin to his firm's Claude organization with **Publish to org**. It was turned down, and he is unsure why, or whether he can reopen the same submission after fixing it.

On Claude Team and Enterprise plans, a reviewer who selects **Deny** on a publish request enters a reason, and the member sees that reason on their plugin's page. Marcus should open his plugin and read it there.

A denial closes that request. It isn't the end for the plugin, however: he can revise it and submit a new request, which waits under **Requests** in **Organization settings** like any other while **Publishing** is set to **Requires review**. The reviewer will be an Owner or Primary Owner or, on Enterprise, a member whose custom role includes managing the organization's libraries.